A research computing administrator stocks a folder with the programs that Claude Desktop needs on her lab's remote servers. Laptops update faster than she can refresh that folder, so the versions often don't match exactly.

The managed setting `sshHostProgramsPreinstalled` handles this on third-party deployments. Claude Desktop v19.39161.1 (2026-12-17, also covering 19.39161.0) changed it so that, where an SSH host lacks the exact versions, Claude uses older copies from the folder that the administrator fills.

The tolerance has bounds. Claude Code can be up to ten versions older, but not older than 2.1.347. The SSH helper must come from the December 15, 2026 release or later. She can let the folder lag a little, as long as its copies stay within both limits.